Two competing car dealerships subscribe to the same listing-writer product, which runs on Claude Models on Google Cloud (Anthropic managed). The developer made one workspace per dealership inside a single Google Cloud project, then noticed in testing that the role used for one dealership also reached the other's uploaded instructions.

That behavior is expected on this platform. The uploads are custom Agent Skills, folders of instructions, scripts and resources for Claude. The workspace is the isolation boundary for custom Skills in general, but here Google Cloud's IAM controls workspace access, and an IAM role applies to every workspace in the project. Workspaces that share a project do not limit who can read, use or manage their resources.

The developer should not count on those two workspaces to separate the dealerships, and should review the platform's cloud access model before choosing a tenant design.